Tomasz reviews findings for a privacy team and distrusts any that he can't trace. For each flagged mismatch he wants the document that triggered it and the policy wording it was compared with.

The sweep report template of the policy-monitor skill (privacy-legal plugin, GitHub repository anthropics/claude-for-legal) puts both in every entry. A REQUIRED gap, where the policy misrepresents current practice, lists the filename or output type that triggered it, a plain description of the new practice, a quote of the current policy or "No coverage", what is missing or inconsistent, and suggested language naming the section to add it to.

An ADVISABLE gap, where the policy is silent but not in conflict, is shorter: the filename, a description, the current policy quote or "Silent", and suggested language. Tomasz opens each named file, compares it with the quote, then edits the draft text.